To open a real-time media connection to a Zoom meeting, the bot in the Zoom plugin's sample needs two identifiers, `rtmsSessionID` and `meetingUUID`. Its webhook route, `POST /webhooks/zoom`, finds them under `payload.object`, calls the connection function with them, and returns a 200 status:

```javascript
const { rtmsSessionID, meetingUUID } = payload.object;
connectToRTMS(rtmsSessionID, meetingUUID);
// ...
res.status(200).send();
```

The partner-built Zoom plugin's guide on retrieving meetings and subscribing to events says these identifiers are delivered by the `meeting.rtms_started` webhook.